**Why a three-statement model is built from formulas**

A three-statement model ties a company's Income Statement, Balance Sheet and Cash Flow Statement together. The 3-statement-model skill, found at `plugins/agent-plugins/model-builder/skills/3-statement-model/SKILL.md` in Anthropic's GitHub repository anthropics/financial-services, covers completing and populating templates of this kind with proper linkages between the three statements. It is meant for requests to fill in, complete or populate a 3-statement model template, including a partially filled IS/BS/CF framework.

The skill calls one rule non-negotiable: formulas over hardcodes. A hardcode is a number typed into a cell as a fixed value. Every projection cell, roll-forward, linkage and subtotal has to be an Excel formula. In Python with openpyxl, the contrast looks like this:

```python
ws["D15"] = "=D14*(1+Assumptions!$B$5)"   # formula string: required
ws["D15"] = 12500                         # computed result: not allowed
```

Just two kinds of cell may hold hardcoded numbers: historical actuals, and assumption drivers in the Assumptions tab.

The reason the skill gives is that the model must flex when scenarios toggle or assumptions change, and that hardcodes break every downstream integrity check silently. Two such checks run across the statements. Once the Balance Sheet is built, Claude is told to show the user the balance check, Assets = Liabilities + Equity, for every period. Once the Cash Flow Statement is built, Claude is told to show the cash tie-out, in which ending cash on the Cash Flow Statement equals cash on the Balance Sheet.